Five small scripts at a film-festival office call Claude to write program notes, and each one has its own function that reads the credential from the environment and hands it to the client. The scripts are about to switch from their current key to a service account key scoped to the organization.

The reading function can go. In the Anthropic TypeScript SDK, the `apiKey` option of `new Anthropic()` defaults to `process.env["ANTHROPIC_API_KEY"]`, so these two clients are equivalent:

```typescript
const explicit = new Anthropic({
  apiKey: process.env["ANTHROPIC_API_KEY"]
});

const implicit = new Anthropic();
```

The new key brings one requirement. When the API key is a personal or service account key scoped to the organization, the workspace ID has to be set in the `anthropic-workspace-id` request header. The SDK has a per-request option for selecting the workspace.